To keep history small, the developer of a code review bot filters each Claude response down to its text and tool calls before saving it. He also notices that some of what Claude writes never reaches the console. The bot is adapted from Anthropic's reference Python loop for async tools on the Messages API, where slow calls get a `"running"` result and finish later.

Thinking blocks bear on both points. A response can include them, so the loop should put each response's entire `content` into `messages`, unfiltered. The reference loop already does this, even though it doesn't set the `thinking` parameter.

Display is separate from storage. The reference loop prints `text` blocks only, so text that arrives as a `thinking` block isn't shown, and any loop that prints the same way has the same gap.